**Q: In a model from the dcf-model skill, blue text means someone typed the number in rather than calculated it, right?**

Right. The dcf-model skill in Anthropic's anthropics/financial-services repository makes the `xlsx` skill's font colors mandatory. Blue text (RGB 0,0,255) marks all hardcoded inputs, such as stock price, shares, historical data and assumptions. Black text (RGB 0,0,0) marks all formulas and calculations. Green text (RGB 0,128,0) marks links to other sheets, such as references to the WACC sheet, which holds the cost of capital calculation. The skill sums up the principle this way: font color tells you what a cell is (input, formula or link), while fill color tells you where you are (header, data or output).